**Q: I've tested server-side fallback with non-streaming calls only. Is that enough to know what my parser and chat history code must handle?**

Not quite. When the `fallbacks` field triggers a server-side fallback on the Claude API, meaning another model took over a refused request, the contents of the response are specified for two cases: with streaming and without it. If any part of your application streams, read up on that case and test it too. Your history code has a separate concern, because there are rules for what you send back on the next turn of the conversation after a fallback. The Server-side fallback responses reference covers the streamed response, the non-streamed response and the next-turn rules.